**`new` with named arguments versus static constructors**

`new` with named arguments is one of two construction patterns among the Anthropic PHP SDK's platform clients. Three classes follow it (the variables are placeholders):

```php
new Anthropic\Bedrock\MantleClient(awsRegion: $region);
new Anthropic\Aws\Client(workspaceId: $workspaceId);         // beta
new Anthropic\GoogleCloud\Client(workspaceId: $workspaceId); // beta
```

Static constructors are the second pattern, also used by three classes. `Anthropic\Vertex\Client` uses `::fromEnvironment()`, `Anthropic\Foundry\Client` uses `::withCredentials()`, and `Anthropic\Bedrock\Client` offers both of those methods.